Annika, a data journalist, keeps other entries in the Discord plugin's settings file and worries that pasting in a new bot token will wipe them or leave the secret readable.

The `/discord:configure` skill, from the Discord plugin in Anthropic's `claude-plugins-official` repository, covers both concerns. Given a token, it trims whitespace and creates the folder:

```bash
mkdir -p ~/.claude/channels/discord
```

It reads the existing `.env` if there is one, updates or adds the `DISCORD_BOT_TOKEN=` line with no quotes around the value, and preserves the other keys. Because the token is a credential, it then restricts the file:

```bash
chmod 600 ~/.claude/channels/discord/.env
```

Finally, Claude confirms the save and shows the no-argument status report, so Annika sees where her setup stands.